A demo for the sales team is an hour away, and Kwame, an organization Owner, still can't get the product catalog gateway linked to Claude. He has waited and retried, yet the dialog keeps saying "The check can't run right now. Try again later, or skip the check and record why."

Claude Tag's **Federated agent access** has a path for this case. The message means Anthropic couldn't produce the test tokens for the connection check, and when it persists, Kwame can connect without it:

1. Select the **Skip the check** option.
2. Enter a **Reason for skipping**.
3. Click **Connect without the check**.

The gateway then has no passed check on record. To record one later, he removes the gateway and reconnects it. Entering the registered address again won't do it, because that normally reruns the check without changing the stored result.